**Long tool loop on the Claude API, no text for the user across many steps. How do I prompt a status update mid-run?**

Track the silence in your own application code, then ask for the update. Keep a count of silent tool-calling steps, meaning steps in which the Claude agent calls tools without telling the user anything. Use that count to decide when a reminder is due, and at that point send a turn-scoped system message, which is a system message scoped to a turn, asking Claude for a progress update. The counting and the reminder both come from your application. Among Anthropic's thinking examples for Claude Platform, "Reminding a quiet agent to send progress updates" shows this pattern with a sample and its result.